**Q: Our company's managed settings make us sign in to Claude Code through the Claude apps gateway. Since that's single sign-on, I assume I should run `claude auth login --sso`?**

Leave the flag off. When managed settings require a sign-in through the Claude apps gateway (the self-hosted server that administrators use to put SSO and policy in front of Claude Code), you run the login command with no flags at all:

```bash
claude auth login
```

Two further conditions apply. The command has to be run in a terminal, and your Claude Code version must be v2.1.316 or later.

The command may point you to `/login`. That one is not a shell command: start `claude` and enter `/login` inside the session.